**How to route an app's Sign in with Claude through your own login page**

A desktop, CLI, or mobile app that waits for a login result has two routes with Sign in with Claude, a Beta Service.

On the direct route, the app itself creates and keeps `state`, `nonce`, and the code verifier, opens the authorization URL in a browser, receives the callback, and checks `state` and `iss`. If it's a confidential client, the values travel in the URL, because a pushed authorization request depends on a client assertion (the JWT that authenticates the client) that the app doesn't hold.

On the other route, the app opens your login page. That page then has to behave as the app's OAuth server, following RFC 8252:

1. Have the app send a `state` and code challenge of its own.
2. Give the app nothing except a single-use code, delivered only by a redirect to a registered URI that the app receives on the device.
3. Match the URI exactly. The one exception is the port of a local URI.
4. If an HTTPS URI lands in a browser, make its server discard the code and redirect to an error page.
5. In the app, check the returned `state`, then redeem the code with the app's verifier.

Neither route permits the back end to collect the callback and relay the outcome to a polling app. A matching `state` can't reveal who approved, so a link sent to another person would log the sender in as that person.

Both routes also forbid pasting the callback URL or code into the app, starting where the callback can't reach the originating device (a chatbot, for example), and starting on a page that identifies the user by a forwardable token or code.